**Design Note: Three Layers for Evaluating Claude Prompts**

**Context.** An evaluation pipeline has to run a prompt against many test cases and keep a score for each. The Python design in the Claude Academy course "Claude with Amazon Bedrock" divides that work among three functions, one responsibility apiece. At the bottom, `run_prompt` executes a single prompt. In the middle, `run_test_case` runs and grades one test case. At the top, `run_eval` handles the dataset as a whole.

**The middle layer.** After obtaining Claude's reply from `run_prompt`, `run_test_case` grades it and returns a dictionary with three keys:

```python
def run_test_case(test_case):
    output = run_prompt(test_case)
    # TODO - Grading
    score = 10
    return {"output": output, "test_case": test_case, "score": score}
```

The 10 is a temporary constant marking where grading will go.

**The top layer.** As the main orchestrator, `run_eval` contains only a loop. It calls `run_test_case` for each entry and appends the returned dictionary to a single list:

```python
def run_eval(dataset):
    results = []
    for test_case in dataset:
        result = run_test_case(test_case)
        results.append(result)
    return results
```

No prompt wording and no scoring rule appears in this function. The template lives in `run_prompt`, and the grading step lives in `run_test_case`.

**Where the effort goes.** Most AI evaluation systems rest on this same pattern of running a prompt, grading a case and looping over a dataset. Orchestration of that kind is simple. The demanding parts are the grading logic, which decides whether Claude's output is correct, and the optimization of the prompt itself, which in this layout correspond to the two lower functions.